**"Approved" or "declined," and nothing more**

A buyer completes a purchase and reads one of two words, "approved" or "declined." The buyer gave Claude no instructions of their own and received no open-ended output. With both sides limited, this fraud check is a non-promptable offering. The practical result on Claude Platform with Enterprise Frontier Safeguards (EFS) is that it can serve customers beyond the eligible ones. EFS through a promptable coding assistant, where people ask for anything, is restricted to eligible customers.